A developer at a retail chain stores the responses from several admin calls in one table. He had been labelling group removals himself by matching on the request URL, and he wants a sturdier way to recognize them.

The response already carries a label. When the Claude API's Remove RBAC Group Member endpoint takes a User out of an RBAC Group, it returns a `DeletedRBACGroupMember` object. Its `type` field gives the deleted object type, and for RBAC Group Members the value is always `"rbac_group_member_deleted"`. He can match on that exact string:

```json
"type": "rbac_group_member_deleted"
```

The same object also holds `rbac_group_id` and `user_id`. The endpoint belongs to the RBAC Groups API, available only to Claude Enterprise organizations, and it cannot change membership of `"scim"` groups, which an identity provider provisions.